Outdated docs are worse than no docs, in the view of Anthropic's Engineering plugin in the anthropics/knowledge-work-plugins repository. That claim is the reason given for the principle "Keep it current", which is number 4 among the five principles of technical writing in the plugin's `documentation` skill.